**Filling in `oid` on my Anthropic federation rule for an AKS workload. Which Azure value is that, and how do I print it?**

It is the Object (principal) ID of the user-assigned managed identity that your Kubernetes service account federates with. Query `principalId`:

```bash
IDENTITY_OBJECT_ID=$(az identity show \
  --resource-group <RESOURCE_GROUP> \
  --name claude-inference-identity \
  --query principalId -o tsv)
```

In the Microsoft Entra token that an Azure Kubernetes Service (AKS) pod obtains through Entra Workload Identity, this ID shows up twice, as `sub` and as `oid`. The federation rule, which decides which tokens can be exchanged for Claude API access tokens under Workload Identity Federation, matches on the `oid` claim. Don't substitute the identity's Client ID, which is a different value.